`sharePipe->subscribe(...)` registers a delegate on a Zoom Video SDK raw data pipe so that the delegate receives screen-share frames. It takes a resolution and the delegate. The Zoom plugin's raw-data example passes `ZoomVideoSDKResolution_1080P` to request high quality for screen share. What comes back is a `ZoomVideoSDKErrors` value, which the example compares with `ZoomVideoSDKErrors_Success`.

```cpp
ZoomVideoSDKErrors ret = sharePipe->subscribe(
    ZoomVideoSDKResolution_1080P,  // Request high quality for screen share
    delegate
);

if (ret == ZoomVideoSDKErrors_Success) {
    shareDataDelegates_[pShareAction] = delegate;
}
```